**I keep trying to claim my Claude gift subscription in the app on my phone and I get an error. Is the gift broken?**

Check where you're redeeming it first. Claude gift subscriptions can only be redeemed on the web, not in the Claude mobile app. When an error appears during redemption, make sure you're signed in to Claude on the web. From there, open the gift email or link and click "Redeem your gift," or enter your gift code at claude.ai/gift/redeem. One more condition matters for phone users: if you have an active Claude subscription through the iOS App Store or Google Play Store, you need to wait until it ends before you can redeem the gift.